# Configuring Thinking in the Beta Messages API

Thinking is the internal reasoning that Claude does while producing a response. In the beta Messages API (`POST /v1/messages`), the `thinking` body parameter configures it with one of four types: `enabled`, `disabled`, `between_tools` or `adaptive`. Support varies by model, both in which `type` values are accepted and in what happens when a request leaves `thinking` out.

Two of the types differ in who decides the amount of reasoning. Under `{"type": "adaptive"}`, Claude chooses when to think and how much. Under `{"type": "enabled"}`, called manual extended thinking, the caller supplies `budget_tokens`, which must be at least 1,024 and less than `max_tokens`. Thinking tokens count toward the `max_tokens` limit.

```json
{
  "max_tokens": 8000,
  "thinking": {
    "type": "enabled",
    "budget_tokens": 4096,
    "display": "summarized",
    "block_binding": {"prefix_mismatch_behavior": "error"}
  }
}
```

Both `enabled` and `adaptive` take a `display` field that controls how thinking content appears in the response. Its values are `summarized`, `omitted`, `updates` and `titles`, and the default depends on the model. With `summarized`, thinking is returned normally. With `omitted`, the thinking content is redacted, but a signature is still returned for multi-turn continuity.

The same two types accept `block_binding`, which governs thinking blocks that a request sends back in `messages`. Such a block fails the conversation check if it was created in a different conversation or if the messages before it have changed since. The `prefix_mismatch_behavior` field decides the outcome. The default, `"error"`, fails the request with a 400 error. The alternative, `"drop_block"`, removes the failing blocks, lets the request proceed and reports each removal in `input_transformations`.